**When Claude Code sessions keep hitting the WebFetch rate limit**

On a network where Claude Code sessions regularly see `The safety check for domain example.com is rate-limited`, pages go unfetched because the check endpoint keeps answering HTTP `429`. The limit on domain checks is shared, and it can stay used up for minutes. If this happens often, you can skip the check that WebFetch runs before fetching a page. To do so, set `skipWebFetchPreflight: true` in Claude Code's settings.